**The EFS encryption key and how it is replaced**

The encryption key in an Enterprise Frontier Safeguards (EFS) setup is replaced in two moves on Claude Models on Google Cloud (Google managed): the platform creates another key, then saves it the same way it saves a new bucket, which means signing in as an admin first. EFS is in beta (Preview on Google Cloud). The earlier key cannot be shut off at that point. Anthropic relies on it for data already stored, so it has to remain working until it expires.